An investment analyst follows a company whose prospects depend on a U.S. patent suit. She wants to compare an analytical write-up with the actual court filings, and she wonders whether Claude could also produce a fresh report through her research service and refresh the docket.

The Ex Parte connector does the first part and not the second. With an Ex Parte Enterprise account that has MCP enabled, she can open original documents through Ex Parte links and review existing analytical reports alongside the filings, as record permissions and document availability allow. The listing states the limit directly: "The connector reads existing reports; it does not generate new reports or automatically update court dockets." She can set a report that already exists next to the filings, but she should not expect the connector to create one or to bring the docket up to date automatically.